Picture a job that fires every night to keep an MCP tunnel's server certificate fresh on Claude Platform, where tunnels are in research preview. If it calls `setup renew-cert` with no threshold, the certificate is reissued nightly, because the default threshold is `0` (always renew). To have the job act only once 30 days or fewer remain, give it a 720-hour threshold through `--renew-before`:

```bash
setup renew-cert --renew-before=720h
```

That line relies on the `--output` default, which applies inside a Kubernetes pod. Elsewhere, add `--output` explicitly.